**CreateEnvironment: four top-level fields**

CreateEnvironment takes four top-level fields in Claude Managed Agents (beta, header `managed-agents-2026-04-01`). `name` is a required string. `description` is an optional string. `config` holds the environment's type, networking and packages. `metadata` holds key-value pairs such as `{"key": "value"}`.

```json
{
  "name": "data-tools",
  "description": "Environment for spreadsheet jobs",
  "config": { "type": "cloud" },
  "metadata": { "key": "value" }
}
```